A SPIRE trust domain signs JWT-SVIDs, its workloads' identity tokens, with its JWT signing keys. Connecting that trust domain to standard OIDC means exposing a discovery document at `/.well-known/openid-configuration` along with a JWKS (JSON Web Key Set) endpoint, after which the tokens need no special handling compared with other OIDC tokens. Teams federating SPIRE workloads with the Claude API in `discovery` mode get both endpoints from one standalone helper, the SPIRE OIDC Discovery Provider.